**Am I locked into Anthropic's demo for computer use?**

*We tried `computer-use-demo` and it works, but it doesn't match our stack. What would we have to replace?*

You aren't tied to it. The reference implementation, `computer-use-demo` in the `anthropics/claude-quickstarts` GitHub repository, bundles every component needed for Claude to use a computer and is meant for getting started. Your own environment has to supply four pieces:

1. A virtualized or containerized environment that is suitable for computer use.
2. Code that implements the computer use tool's actions, such as screenshots, clicks and typing.
3. An agent loop that calls the Claude API and runs the returned `tool_use` blocks with your implementations.
4. An API or UI through which user input starts that loop.